**Code review: a script that refreshes a Claude Code plugin marketplace**

The submitted script is meant to pull in new plugin versions from a marketplace, a source that Claude Code installs plugins from:

```bash
claude plugin marketplace remove your-org/your-marketplace
claude plugin marketplace add your-org/your-marketplace
claude plugin marketplace update --json
```

**Line 1, wrong argument.** `remove` (alias `rm`) deletes a marketplace's declaration from settings and expects the name shown by `claude plugin marketplace list`, here `your-marketplace`. The script passes the `owner/repo` source that belongs to `add`.

**Lines 1 and 2, destructive approach.** Correcting the name would make things worse. Once the last scope declaring a marketplace loses it, Claude Code deletes the cache, uninstalls all plugins installed from that marketplace, and deletes their saved options, secrets and data where it can. Remove-then-add is therefore no way to refresh. `claude plugin marketplace update` fetches new plugins and versions from the source and leaves installed plugins in place.

**Line 3, refused flag.** `update` with no name refreshes every marketplace, but in that form it rejects `--json` and exits `1`. JSON output needs a named marketplace.

Suggested replacement:

```bash
claude plugin marketplace update your-marketplace --json | tail -n 1
```

With `--json`, the final line of stdout is a single JSON object giving the command's success or failure and its message, which is why the pipeline keeps only that line. The flag works the same way on `remove`, and on both commands it needs Claude Code v2.1.287 or later. If the goal is to refresh everything, run `claude plugin marketplace update` without the flag and expect a count such as `Successfully updated 2 marketplaces`; a named run prints `Successfully updated marketplace: your-marketplace`.